Tomás is building an internal admin form where a teammate picks one Claude conversation to remove. He is deciding what the form should collect to identify the conversation, and where that value belongs in the request.

The Claude API's Delete chat compliance endpoint needs one path parameter, `claude_chat_id`. It is a string holding the chat's tagged ID, such as `claude_chat_abc123`, and it goes directly into the URL pattern `DELETE /v1/compliance/apps/chats/{claude_chat_id}`. For that example ID, the request line is:

```
DELETE /v1/compliance/apps/chats/claude_chat_abc123
```

His form should therefore collect the full tagged ID, including its `claude_chat_` prefix as in the example, and place it at the end of the path. Since the endpoint permanently deletes the chat and all associated messages and files with no undo, a confirmation step that shows the ID back to the teammate is worth adding.